A small difference between two variants of a Claude app may fail to clear noise, and a custom results page for an eval hillclimb should not dress it up as a gain or a loss. On such a page, made in addition to `report.html`, a change receives colour or bold only if it clears noise. The qualifier sits next to the score itself, given either as the interval or as the words "within noise".